`refresh` is the additive-only update mode for the baseline of the `owner-liveness-sweep` action in anthropics/claude-plugins-community. It adds live owners that are not yet baselined, prunes orphans (owners whose entries have left the corpus), and never rewrites an existing recorded id. While any `identity_changed` finding is present, meaning a login resolves to a different GitHub account id than recorded, `refresh` refuses to run. Those findings must be resolved first by reviewing the affected entries.